After a weekend tournament, an esports organizer asks how many times the match-recap agent job executed. The developer plans to fetch that history and notes that a request returning many rows must need the `list` permission.

The guess misses. In Claude Models on Google Cloud (Anthropic managed), the job is a deployment and its executions are deployment runs. Reading runs needs the IAM permission `deployments.get`, even for the route that returns the collection:

```
GET /v1/deployment_runs
GET /v1/deployment_runs/{deployment_run_id}
GET /v1/deployments/{deployment_id}
```

All three routes fall under `deployments.get`. The permission `deployments.list` authorizes a single route, `GET /v1/deployments`, which enumerates the deployments themselves. Both permissions are read-only and appear in `roles/claude.viewer`, `roles/claude.user` and `roles/claude.admin`, so the Viewer role is enough for this report. An HTTP 403 on either runs route means that the caller lacks `deployments.get`.